In non-interactive mode, Claude Code by default doesn't refresh plugin state between turns after a background install finishes. Doing so would alter the system prompt mid-session and cost that turn its prompt cache. If you accept the invalidated cache in exchange for updated plugin state, opt in by setting `CLAUDE_CODE_ENABLE_BACKGROUND_PLUGIN_REFRESH` to `1`; the refresh then happens at turn boundaries.

```json
{
  "env": {
    "CLAUDE_CODE_ENABLE_BACKGROUND_PLUGIN_REFRESH": "1"
  }
}
```